**Running an agent in an isolated worktree with Claude Code. `git bisect run` refused, and my `WorktreeCreate` hook path got rejected too. Why?**

Both come from Claude Code 2.1.325. Worktree isolation now refuses three things for an isolated worktree session or agent: `git bisect run`, `git maintenance register|start`, and the set-up commands of `scalar`. The session or agent is told what still works.

The hook rejection is a separate change. The EnterWorktree tool now refuses a path from a `WorktreeCreate` hook if that path passes through a symlink inside the project. Fix it by having the hook print the real path.